Response headers whose names match `anthropic-fast-*` report usage against a set of Claude API limits that is kept apart from the standard rate limits. The limit values are visible in the Claude Console on the Rate limits page, and going over one returns a 429 carrying a `retry-after` header. These are the fast mode rate limits. They cover each model with fast mode, for requests whose JSON body includes this field:

```json
{"speed": "fast"}
```